**Q: Can I check how my iOS app looks on a folding iPhone from inside Claude Desktop?**

Yes, with some conditions. Claude Desktop v6.6395.0 (2026-11-17) added iPhone Duo support to the iOS Simulator pane in Code. You can test your app on an iPhone Duo simulator and fold it into three positions: closed, half open, or open.

The feature requires Xcode 27.1 or later, so update Xcode if your version is older. At the time of that release, iPhone Duo support was not yet available in third-party deployments of Claude Desktop.